Prompt cache writes on the Claude API are priced as a multiple of the input rate: 1.25x for the 5-minute duration and 2x for the 1-hour duration. Cache reads cost a fraction of base input, and that fraction differs by model, so no single figure holds for all models. When computing costs, current rates and multiplier values should be taken from the pricing page, not from memory.